**Isn't `workflows` a switch that makes the agent orchestrate things on its own judgment? I enabled it in Claude Managed Agents (beta) and planned to leave the system prompt alone.**

The setting does half the job. Enabling `workflows` gives the agent the ability to start a workflow run, in which several agents work through a task with many pieces. When to use that ability comes from a line in the agent's `system` prompt, and dynamic workflows shouldn't be turned on without one.

Give the line a condition, for example: "Start a workflow run when a request involves hundreds of records; handle smaller requests directly." Avoid an unconditional order to start a run on every task. Each agent in a run uses tokens, so a blanket rule spends them on requests that never needed a run.